**Q: My Anthropic profile login expired in Claude Code. Is redoing the profile my only option, or can I switch to my claude.ai account?**

That depends on which message Claude Code displays. Every version of this authentication error offers re-authenticating the Anthropic profile, and some also offer `/login`:

```
Anthropic profile login expired · Re-authenticate your Anthropic profile
Login expired · Run /login to sign in again, or re-authenticate your Anthropic profile
Anthropic profile login expired · Run /login to use your claude.ai account instead, or re-authenticate the profile
```

The first names only the profile route. The second lets you run `/login` to sign in again. The third is the one that answers your question: it says you can run `/login` to use your claude.ai account in place of the profile.